A bicycle accessories brand is launching a new rack, and Hannah has to produce a press release, a landing page, and a newsletter. She keeps a spreadsheet of layout habits for each kind of piece and looks up search advice separately every time.

The Marketing plugin for Claude Cowork, a set of skills for content and campaign work, includes a skill for this: `/draft-content`. It drafts blog posts, social media, email newsletters, landing pages, press releases, and case studies. The drafts come with channel-specific formatting and SEO recommendations, which covers both things Hannah was handling by hand.

She adds the Marketing plugin and describes the task, such as a press release for the rack launch, and the relevant skill runs. Where an admin manages plugins, the Marketing plugin may not be available to her yet.